Arrears-only (postpaid) billing is the payment model for both Claude Platform on AWS and Claude in Microsoft Foundry, and neither has prepaid credits. Usage is metered to the marketplace hourly, and invoices are monthly. The metered amount is pre-tax. Tax is handled by AWS Marketplace in the case of Claude Platform on AWS and by Azure Marketplace in the case of Claude in Microsoft Foundry.